The memo from Anthropic's ip-legal infringement-triage skill (claude-for-legal repository) ends with a section called "Citation verification". It states that every case, statute, registration number, claim quote and exhibit cited in the memo must be verified against the authoritative source before anyone relies on it. It adds that jurisdictional tests vary by circuit and change over time, so the current controlling authority has to be confirmed.